A Discord bot runs tabletop adventures through Claude Managed Agents. When a player types an action, the bot forwards it to the session and then starts listening, and on quick turns part of the activity never reaches the channel.

The order of the two calls causes this. A session's Server-Sent Events (SSE) stream, `GET /v1/sessions/{id}/events/stream`, carries only events that occur after the connection opens. Anything emitted between sending and connecting is lost to that stream. Connect first, then post to `POST /v1/sessions/{id}/events`. In this TypeScript, `openStream` and `sendMessage` are the bot's own wrappers around those two endpoints:

```ts
const stream = await openStream(sessionId);  // opens SSE connection
await sendMessage(sessionId, text);
```

With the connection already open when the player's message goes in, the events that the message triggers arrive on the stream the bot is reading.